Missing or failing write tools in the local Microsoft 365 connector, which Claude Desktop on 3P runs as a local process on each user's device, mean that the matching write scope was left out of the connector's entry. An administrator resolves this in two places. The Entra app registration needs consent for the write scope, and the managed configuration entry needs that scope listed in its `scope` field.